Anthropic's guide "Claude for the financial industry" states that AI is rapidly transforming financial services. It names three areas in which executives face pressure: margins, talent and regulation. According to the guide, executives under those pressures are embracing AI technology in order to get "faster, better answers."